The Breezing connector for Claude includes tools named after the accounting platforms that Breezing, a crypto accounting product, books journals to. For QuickBooks Online, the tools with the `qbo_` prefix include `qbo_sync`, `qbo_accounts_create`, `qbo_accounts_refresh`, `qbo_classes_refresh` and `qbo_entities_refresh`. For Bexio, the connector's tools include `bexio_sync` and `bexio_accounts_refresh`.